`traces.endpoint_url`, as returned on a Claude API telemetry destination (beta), is either a string or `null`. A string is the complete URL to which the API posts OpenTelemetry traces, shown exactly as it was registered. `null` means the destination has no separate traces URL. In that case the API takes the destination's top-level `endpoint_url` and appends `/v1/traces`, so a base of `https://gateway.example.com` receives traces at `https://gateway.example.com/v1/traces`.